**Q: Our Claude Code self-hosted orchestrator looks like a single point of failure. I figured a second copy would start duplicate runners, so we've stuck with one. Am I right?**

You can run more than one. The orchestrator, which polls Anthropic for spawn requests and runs your `spawn-runner` hook to boot a runner per session, keeps no state between polls. Two or more replicas can therefore serve the same environment for availability. Each spawn request is claimed server-side by exactly one replica.

One setting has to match: all replicas must use the same `--expected-spawn-seconds` value. That value is the server-side lease on a spawn request, and the work order a new runner registers with expires along with it. Self-hosted environments are in public beta on Team and Enterprise plans.